An operations lead at a small clinic likes to know the moving parts of anything she installs. She is about to add a plugin that lets Claude set alarms on her iPhone and asks what comes bundled with it besides the connection itself.

The plugin is Superclock, from the Claude marketplace. Alongside its connector to `mcp.superclock.app`, it includes three skills, each a named description of a job and of when to use it. The first, `superclock-alarms`, handles alarms, timers and limits on time in apps. The second, `superclock-cannot-do`, records what Superclock cannot do so that an assistant says so plainly. The third, `superclock-onboarding`, covers setup: connecting Superclock and checking that a device is signed in.